**Syntax for mentioning a file in a Claude Code prompt?**

I want Claude to look at one particular file.

**Answer:** Type `@` and follow it with the file's path, in the pattern `@path/to/file`. For a login module, the reference is `@src/auth/login.ts`, and it goes straight into your prompt:

```
Users with no email are crashing in @src/auth/login.ts. Make it handle that gracefully and add a test.
```

You aren't required to do this, because Claude Code is able to search the codebase by itself. When you already know which file matters, though, the `@` reference is quicker and consumes fewer tokens than leaving Claude to find it.